Routing tickets by searching error text for keywords has been unreliable for Hamid, who handles cloud operations at a freight broker. The errors come from verification of the company's Cloud Storage buckets for Claude on Google Cloud's Agent Platform.

He can route on the `check` field instead. The Claude API's Get Google-Managed Project Data Controls endpoint (`GET /v1/organizations/providers/google/projects/{project_number}/data_controls`, in beta, with `anthropic-beta: google-managed-data-controls-2026-09-01`, for a project his organization has proved it owns) lists a region's failed verification checks in `failed_checks`, under the enabled `storage` control's `status` map.

Each entry's `check` is one of eleven values: `bucket_settings`, `deletion_policy`, `encryption`, `grant_mismatch`, `kms_key_refused`, `label_mismatch`, `lifecycle_rules`, `location_mismatch`, `probe_failed`, `project_not_verified` or `versioning`. Anthropic may add values, so Hamid's routing table needs a default queue for any name it doesn't recognize. The entry's `message` can go in the ticket body.